**Q: Where do the numbers for AP accruals come from, per Anthropic's journal-entry-prep skill?**

An accounts payable (AP) accrual covers goods or services received but not yet invoiced at period end. The journal-entry-prep skill in Anthropic's Finance & Accounting plugin, kept in the anthropics/knowledge-work-plugins repository, names four sources for calculating the amount:

1. Open purchase orders with confirmed receipts
2. Contracts with services rendered but unbilled
3. Recurring vendor arrangements, such as utilities, subscriptions and professional services
4. Employee expense reports submitted but not yet processed

The first item carries a condition: the skill points to open purchase orders whose receipt has been confirmed. Entries built from these sources should be reviewed by qualified financial professionals before posting.